`ProxyJump isn’t supported`, `Kerberos isn’t supported` and `Host key can’t be checked` are Claude Desktop messages on Windows that share one cause. Desktop is making the SSH connection with its own built-in SSH client instead of Microsoft's OpenSSH client. The same problems can also appear as `<host> needs a jump host, which Claude can’t use here`, `<host> needs Kerberos, which Claude can’t use here` or `Claude can’t check <host>’s key here`. To resolve any of them, set up Desktop so that it connects through Microsoft's OpenSSH client.